**Q: Our people already use Claude chat every day. Do we really need training for Claude Cowork?**

Yes. Without enablement, users may treat Claude Cowork as indistinguishable from Chat. The two work differently: in a chat, users collaborate with Claude, prompting back and forth toward an answer, while in Claude Cowork they delegate a task and Claude executes it on their behalf.

A training program's job is to build the habit of delegation: describing a task, providing context and tools, and coming back to finished work. Anthropic's recommended structured programs for this include All-Staff 101 workshops, department-level sessions built on a team's real work, office hours with champions (enthusiastic early adopters), and trackable courses in a learning management system.